**How to download a multi-page usage report with cURL**

Large results from the legacy Usage and Cost API, which serves Claude Console organizations, come back in pages. The procedure is the same for `/v1/organizations/usage_report/messages` and `/v1/organizations/cost_report`.

1. Send the initial request.

```bash
curl "https://api.anthropic.com/v1/organizations/usage_report/messages?\
starting_at=2025-01-01T00:00:00Z&\
ending_at=2025-01-31T00:00:00Z&\
limit=7" \
  -H "anthropic-version: 2026-10-21" \
  -H "x-api-key: $ANTHROPIC_ADMIN_KEY"
```

2. Check `has_more` in the response. When it is `true`, copy the `next_page` value, for example `page_xyz...`.

3. Repeat the request with that value in the `page` query parameter.

```bash
curl "https://api.anthropic.com/v1/organizations/usage_report/messages?\
starting_at=2025-01-01T00:00:00Z&\
ending_at=2025-01-31T00:00:00Z&\
limit=7&\
page=page_xyz..." \
  -H "anthropic-version: 2026-10-21" \
  -H "x-api-key: $ANTHROPIC_ADMIN_KEY"
```

4. Stop once a response has `has_more` set to `false`.

The response field is called `next_page`, while the request parameter is called `page`.

You do not need to wait a minute between pages. The API supports one poll per minute for sustained use, and faster requests are acceptable in short bursts such as a paginated download. If the data feeds a dashboard that refreshes often, cache what you fetched.

Choose the date range with completeness in mind. The API releases a time bucket (one aggregation interval) only when that bucket has ended, so the UTC minute, hour, or day in progress is left out. Usage typically shows up about 30 minutes after a request completes, sometimes later, which means a bucket that closed within roughly the past half hour may still be partial or empty.